Finding genes that differ between two clusters of cells is a step in the CITE-seq workflow of the scvi-tools skill, shipped in Anthropic's Bio-Research plugin (anthropics/knowledge-work-plugins). Once a totalVI model has been trained on the RNA and surface protein data and cells have Leiden cluster labels, the skill's totalVI reference compares cluster `"0"` with cluster `"1"`. It does so by calling `differential_expression` on the trained model and saving the output as `de_rna`:

```python
de_rna = model.differential_expression(groupby="leiden", group1="0", group2="1")
```